`call_pickup_group` is the resource name that Zoom Phone's granular OAuth scopes use for a Group Call Pickup group itself. The partner-built Zoom plugin in anthropics/knowledge-work-plugins lists four endpoints against it, one per action. Adding a group call pickup object takes the `write` scope, getting a group by ID takes `read`, updating the group call pickup information takes `update`, and deleting group call pickup objects takes `delete`. Every one comes with an `:admin` or a `:master` suffix; the `:admin` forms are:

```
phone:write:call_pickup_group:admin
phone:read:call_pickup_group:admin
phone:update:call_pickup_group:admin
phone:delete:call_pickup_group:admin
```